When an MCP server tells a request to go to a different path, a Claude Enterprise MCP tunnel passes that answer back as it is, and the proxy logs `request completed` with 301, 302, 307, or 308. Find the path where the redirect ends, and note whether its last character is a slash. That final path, trailing slash included, is what belongs in the connector URL.